Receiving tokens from the Claude API as they are generated is only half of a live display, since Python also has to write them out right away. Always flushing the output takes care of the second half. Whether the text comes from `stream.text_stream` or from `text_delta` events in the Python SDK, the `print()` call should include `flush=True`.

```python
with client.messages.stream(
    model="claude-opus-5-6",
    max_tokens=64000,
    messages=[{"role": "user", "content": "Tell a joke"}]
) as stream:
    for event in stream:
        if event.type == "content_block_delta" and event.delta.type == "text_delta":
            print(event.delta.text, end="", flush=True)
```